**Q: I'm new to MCP apps. What happens between Claude using my tool and my widget showing up in the chat?**

An MCP app widget is interactive HTML rendered inline in chat, built with the `@modelcontextprotocol/ext-apps` package. The `build-mcp-app` skill in the `mcp-server-dev` plugin lays out this order:

1. Claude calls a tool that declares `_meta.ui.resourceUri`.
2. The host fetches that resource, which is your HTML, and mounts a fresh iframe for this call.
3. The widget script runs, sets its handlers and calls `await app.connect()`.
4. The host pipes the tool's return value to the widget, so `ontoolresult` fires.
5. The widget renders and the user interacts with it.
6. As needed, the widget calls `sendMessage` (a visible chat message), `updateModelContext` (a silent context update) or `callServerTool` (a direct call to your server).